**Nervous question. If Anthropic launches a stronger Sonnet overnight, could my traffic on `claude-sonnet-4-6` get switched over without my say?**

It won't. The ID `claude-sonnet-4-6` is tied to one fixed snapshot of Claude Sonnet 4.6 and is not an evergreen pointer to the latest or best-performing model. The same holds for every dateless ID in the Claude 4.6 generation and later.

Anthropic leaves the weights and configuration of an existing model ID alone, and an updated version arrives under a new ID. Your requests reach it once you send that new ID.

Two things can still affect you. Serving infrastructure, such as the request router, safety classifiers and sampling logic, can be updated and occasionally cause minor behavior differences. The ID also has its own deprecation and retirement schedule.